A finance student has just added a stock research plugin to Claude and notices that it came with a second item besides the connector. He wonders what the extra piece is for and at what point it is supposed to come into play. The plugin is Equibles, from the Claude marketplace, and the second item is a skill named `equibles`. Its description gives both the timing and the reason: "Load before the first Equibles MCP tool call in a conversation, because it holds the call budget, citation and card rules every Equibles answer needs." In practice, the skill comes first in a conversation, ahead of any call to the Equibles tools, since it carries three sets of rules: the call budget, the citation rules and the card rules.